**Responding to a lost or ended session in the Zoom Video SDK for Web**

A user can be disconnected for reasons such as `'ended by host'`, `'kicked by host'` or `'session ended'`, among others. In the Zoom plugin's example for the Zoom Video SDK for Web, the app answers a disconnect by cleaning up and then telling the user the reason. A dropped connection that is being retried gets a reconnecting UI instead, while an outright failure is written to the console as an error. These three responses match the `'Closed'`, `'Reconnecting'` and `'Fail'` states of the `connection-change` event.

```javascript
// Called when state is 'Closed'
function handleDisconnect(reason) {
  // Reasons: 'ended by host', 'kicked by host', 'session ended', etc.
  cleanup();
  showDisconnectMessage(reason);
}
```